**Encoding `@` in server addresses**

A bike-share company routes model calls for its support agent through an internal address with a team tag in the path: `https://llm.example.com/teams/@support`. After self-hosted Claude Managed Agents is upgraded from 0.16.0 to 0.20.0, the server refuses to start.

For upgrades from 0.16.0 or earlier, an `@` after the host stops the server from starting. In the server's `ANTHROPIC_BASE_URL`, an AWS endpoint, or a credential profile's `base_url`, write the character as `%40`:

```bash
ANTHROPIC_BASE_URL=https://llm.example.com/teams/%40support
```

An `issuer_url`, the address of the sign-in token issuer, is handled differently. If it has an `@` after the host, get an address without one from the identity provider, or the server doesn't start.